**Q: Where do I create a Zoom app for backend use, and which credentials do I need to copy down?**

You create it in the Zoom App Marketplace. The authentication-flows guide in the partner-built Zoom plugin (Anthropic's knowledge-work-plugins repository) gives four setup steps for Server-to-Server OAuth, the flow it recommends for backends:

1. Go to the Zoom App Marketplace at `https://marketplace.zoom.us/`, then choose **Develop** → **Build App**.
2. Select **Server-to-Server OAuth**.
3. Note the **Account ID**, **Client ID** and **Client Secret**.
4. Add the required scopes, which are the permissions the app holds. The guide's examples are `meeting:write:admin` and `user:read:admin`.

All three credentials are used later when the app requests an access token.